At a sports statistics startup, a Claude Managed Agents (beta) agent compiles season recaps from match logs with dynamic workflow runs. A run ends, and then the session goes idle with `retries_exhausted`, meaning the agent gave up on an error. Should the recap be published?

Not on that signal. Such an idle can come before or after the agent read the run's ending notice (the off-stream message that the server sends it when a run ends), and the idle doesn't say which. It never counts as done.

What happens next decides the response. If the session returns to `running` on its own, the agent is taking its turn on a notice, so wait for the next idle. Otherwise treat it as a failed agent turn: send a `user.message` to let the agent go on, or read each run's result from its `workflow_run.status_ended` event.